The authentication boundary, as defined by the Claude Security plugin's Early Reachability Audit, is the code point where the peer's identity is established under the program's own model. That means the first successful credential check, key verification or session validation. Pre-authentication code is everything executable on a path from input acceptance up to that point, and it includes the authentication code itself. A path counts as pre-authentication when some execution reaches it before any mechanism has succeeded, because the attacker chooses which mechanism to use or engages none.